Code execution and file creation lets Claude produce four office file types directly in a conversation: Excel spreadsheets (.xlsx), PowerPoint presentations (.pptx), Word documents (.docx) and PDF files. You can download a finished file or save it straight to Google Drive. The feature is available on Free, Pro, Max, Ultra, Team and Enterprise plans across the web, Claude Desktop and Claude Mobile. One exception applies: after Claude uses your linked accounts in Personal Finance in a chat, it may not be able to make Word, Excel, PowerPoint or PDF files.